An HR director whose company employs warehouse staff in California is reading the jurisdiction table produced by Anthropic's employment-legal plugin (claude-for-legal repository) and wants to know what to expect in that state's row.

The cold-start-interview skill builds the table with one row per state or country where the company has employees. Its California row lists these special rules: no non-competes, final pay due on the last day (or within 72 hours if the employee quits without notice), meal/rest break penalties, and PAGA exposure. Under Auto-escalate, the column for matters that get escalated automatically, it lists any termination and any restrictive covenant.

The skill singles this row out for review. After writing the practice profile, Claude tells the user: "Here's your jurisdiction table. The California row is the one to double-check." Like all of the plugin's output, the table is a draft for a lawyer to verify.